**Q: Top level of an Allotrope Simple Model file, per the instrument-data-to-allotrope skill: what's in it?**

The root is a `<technique>-aggregate-document`, where `<technique>` is a placeholder for the technique in question. The Field Classification Guide in the instrument-data-to-allotrope skill (part of Anthropic's bio-research plugin) shows three things directly beneath that root in the Allotrope Simple Model (ASM) hierarchy:

- `device-system-document` holds instrument hardware information.
- `data-system-document` holds software and conversion information.
- `<technique>-document[]` is an array whose entries hold per-run or per-sequence data.

Hardware and software details therefore sit beside the array of runs rather than inside it. The analyst, measurements, processed data and calculated data are found one level down, inside each `<technique>-document` entry.